Some jobs call for Claude to handle the material itself, reading a file, editing it, and producing a real output. The Anthropic product built for that hands-on access to a person's files, folders, and apps is Claude Cowork. Reading, editing, and producing outputs are the three things Claude does with that material when it works in Cowork.